**reference/oee.md in the daily-production-report skill**

The `daily-production-report` skill in Anthropic's Claude for Manufacturing plugin ships with a reference file, `reference/oee.md`, titled "OEE — the three components and the traps". Its first instruction to Claude is "Load this before computing anything." The file defines OEE, a figure it describes as the number everyone in plant operations knows by heart, as the product of three components:

```
OEE = Availability × Performance × Quality
```

Later parts of the file give a formula for each component and list the mistakes to avoid.